**Q: Our team is hitting several certificate errors with Claude Code. Is there one fix for all of them?**

No, they fall into three groups. CA certificates are the certificate authority certificates your machine trusts when verifying a secure connection.

- `TLS connect error` or `SSL/TLS secure channel`: update your CA certificates.
- `unable to get local issuer certificate`: configure your corporate CA certificates.
- `CRYPT_E_NO_REVOCATION_CHECK` or `CRYPT_E_REVOCATION_OFFLINE`: the revocation check, which asks whether a certificate has been withdrawn, is blocked, and you need to work around that block.

`Failed to fetch version` can belong to the second group too. If it comes with a certificate error, configure corporate CA certificates; otherwise check your network and proxy settings.